Responses from the Claude Code Analytics API include only data older than 1 hour. The cutoff exists to keep paginated results consistent while a client follows the `next_page` cursor from one request to the next. As a consequence, a query for the current UTC day lacks the most recent hour of Claude Code activity, and totals for that day should be read with the missing hour in mind.